# How to port a per-user cost report to the Usage and Cost Analytics API (Python)

Claude Enterprise organizations that read monthly per-user cost from the legacy `user_cost_report` endpoint can get the same view, with extra dimensions, from the cost endpoint of the Usage and Cost Analytics API (beta). The Python SDK sends the beta header and fetches further pages as you iterate.

The legacy call returns one row per user, with the actor and amount at the top level of the row:

```python
client = anthropic.Anthropic()

rows = client.beta.organization.analytics.user_cost_report.list(
    starting_at="2026-09-01T00:00:00Z",
    ending_at="2026-10-01T00:00:00Z",
    limit=100,
)

for row in rows:
    if row.actor.type == "user_actor":
        print(f"{row.actor.user_id}: {row.amount}")
```

1. Switch the method to `analytics.cost.list` and group by `actor`, the identity that made each request. Further dimensions such as `product` can join it.
2. Pass `actor_types=["user_actor"]`. Leaving it out adds rows for non-user identities, plus an `actor: null` row for unattributed usage.
3. Read dimensions from `row.group` and the amount from `row.cost.amount`.

```python
client = anthropic.Anthropic()

rows = client.beta.organization.analytics.cost.list(
    starting_at="2026-09-01T00:00:00Z",
    ending_at="2026-10-01T00:00:00Z",
    actor_types=["user_actor"],
    group_by=["actor", "product"],
    limit=100,
)

for row in rows:
    actor = row.group.actor
    if actor is not None and actor.type == "user_actor":
        print(f"{actor.user_id} {row.group.product}: {row.cost.amount}")
```

4. Rename any `user_ids[]` filter to `actor_ids[]`. The tagged `user_...` IDs you already store are still the right values.
5. If the old request used `exclude_deleted_users`, keep `actor` in the grouping, because the parameter causes a 400 error without `group_by[]=actor`. It removes only rows whose actor is a user marked `deleted: true`, so other identities and `actor: null` rows are untouched by it.

The replacement for `user_usage_report` follows the same pattern on the usage endpoint: `group_by[]=actor&actor_types[]=user_actor`.